A fitness coach in Cape Town with a large social media following posted his Claude invitation link and watched new users pour in. He had two questions: did his chances reset each day, and was there any point in pushing for hundreds of sign-ups? In the Claude 4 Invite Contest, a referral sweepstakes for four months of the Max plan, entries accumulated for the entire 10-day duration of the contest, so early referrals kept counting. More successful referrals meant better chances of winning, but entries were capped at a maximum of 100. A referral was successful when a unique new user signed up through his link and sent at least one message to Claude. As a Pro user over 18 in South Africa, he was eligible.